# Design note: narrowing access in a Claude Tag Bundle pipeline

A pipeline that grants and removes a team's GitHub repositories is one of the intended uses of the Claude Tag Bundle repositories API, along with keeping a version-controlled list and giving Claude read access without write access. A single one-off edit is better made to the Bundle in claude.ai. The Claude Tag API is in beta and limited to Claude Enterprise organizations. A Bundle is what gives Claude repository access in Slack, by way of a write list (`repositories`) and a read-only list (`read_only_repositories`).

The pipeline has three ways to narrow access.

**Remove a named repository.** Send its list with that entry left out. An empty list removes all of the list's entries. Before either, check what access will remain afterward, for instance through a different Bundle.

**Remove a repository under an `owner/*` entry.** Such an entry spans a GitHub organization, so the pipeline swaps it for the individual repositories to keep. Two consequences follow. Repositories that Claude's GitHub App reaches later are no longer covered. The swap also counts as adding repositories, which organizations with restricted changes can't do.

**Downgrade to read-only.** Send both lists together. This Python call moves `acme/api` off the write list:

```python
client = anthropic.Anthropic()

client.beta.organization.claude_tag.bundles.repositories.update(
    "capp_011CZkZjLP1cWxj5EtMmdgbq",
    repositories=["acme-labs/*", "acme/web"],
    read_only_repositories=["acme/api", "acme/docs"],
)
```

Overlap between the lists isn't allowed, so when an `owner/*` entry covers the repository being downgraded, that entry has to be replaced as well.